**Decision guide: links and skill choice for Zoom Virtual Agent on Android**

This guide reflects `virtual-agent/android`, a skill in the partner-built Zoom plugin for Claude, found in Anthropic's knowledge-work-plugins repository on GitHub. It assumes an Android app that embeds Zoom Virtual Agent in a WebView.

**Where does the app enforce its URL policy?** The skill places it in `shouldOverrideUrlLoading`.

**Are multi-window callbacks required?** No. The skill names them as an optional addition to the URL policy.

**Which link mechanism is preferred?** According to the skill's hard guardrails, the preferred approach is DOM links or `window.open` handling, plus explicit native routing.

**What about an app that already handles the `openURL` command?** That handling is legacy in the skill's terms, and the guardrails allow it as a compatibility path only.

**Which topics match this skill?** Its declared triggers show the ground it covers: "virtual agent android", "android webview zva", "zoomCampaignSdk:ready android", "support_handoff android" and "javascriptinterface". Its frontmatter also carries `user-invocable: false`.

**When does another skill fit better?** The skill chains to two others in the Zoom plugin:

| Need | Skill |
|---|---|
| Product-level patterns for Virtual Agent | parent virtual-agent skill (`../SKILL.md`) |
| Contact Center mobile scope | `contact-center/android` (`../../contact-center/android/SKILL.md`) |

A question about routing a link out of the Android WebView therefore stays with `virtual-agent/android`, while a question about Contact Center on mobile goes to `contact-center/android`.